Early access on the Claude API works by opting in. A developer who needs an experimental feature or a new model capability ahead of its arrival in the standard API uses a beta header to reach it. Take a developer deploying self-hosted workers, the processes that claim and run Claude Managed Agents sessions on the developer's hosts. Prebuilt workers are in beta, and the matching required header is `managed-agents-2026-04-01`.